# An Eval Over Its Lifetime

Anthropic's eval-audit-and-sweep skill, from the "Picking the Right Model" workshop in the cwc-workshops GitHub repository, has Claude suggest framing an audit as the start of a maintenance loop instead of a one-time gate. Its `audit.md` says the most reliable evals are maintained like test suites. The stages below arrange that advice by the event that prompts it.

**At the first audit.** Have a strong model read the tasks, the rubric and a handful of graded transcripts, and ask where a reasonable person might disagree with the label. This is a cheap way to surface ambiguity the authors no longer notice. Scaled up to one isolated judgement per task, it produces a shortlist for human review and is no substitute for it.

**When choosing a judge and the models to test.** Check whether the LLM judge, the model doing the grading, shares a family with any model under test. The checklist says judges tend to prefer outputs resembling their own, a bias it calls self-preference. A judge from a different provider mitigates it, as does a majority vote among judges from different families.

**When production reveals a new failure mode.** Add it to the suite as a new case.

**When items become saturated.** Retire them or harden them.

**When the grader drifts.** Re-calibrate it. Because scores on either side of a grader change are not comparable, the grader prompt, the rubric and any normalisation code should be versioned alongside the task set.

**When reporting trends over time.** Record with each data point which grader version produced it.